Collecting every invite or every member of a Claude Enterprise organization over raw HTTP means looping on the Admin API until a response reports `has_more` as `false`. Each request asks for up to 1,000 items through `limit`, or 20 when it is omitted. The loop moves on using `first_id` and `last_id` from the previous response, sending either `before_id` or `after_id` but never both. This scheme is called ID-based pagination.